The `match` and `target` blocks of a Claude Workload Identity Federation (WIF) rule tie an AWS IAM role to an Anthropic service account. In this example, `match` names the `inference-worker` role and the audience, while `target` names the service account. The rule also sets a workspace, the `workspace:developer` scope, and `token_lifetime_seconds` of 600:

```json
{
  "name": "prod-inference",
  "issuer_id": "fdis_...",
  "match": {
    "subject_prefix": "arn:aws:iam::123456789012:role/inference-worker",
    "audience": "https://api.anthropic.com"
  },
  "target": { "type": "service_account", "service_account_id": "svac_..." },
  "workspace_id": "wrkspc_...",
  "oauth_scope": "workspace:developer",
  "token_lifetime_seconds": 600
}
```